A comparison that turns caching off in one arm and sends only new messages in the other tests the wrong thing. On the Claude API, skipping the re-upload of history does not spare the model from reading the whole conversation, and nothing gets cached by it. That upload-skipping feature is the message thread, and its gain is measured on top of prompt caching, which stays on in the threaded and the unthreaded run alike.